**Worked Example: Fixing an Unsourced Claim in a Federal Application**

This example comes from the gotchas file of grant-rfp-writer, a skill in Anthropic's small-business plugin. Riverbend is a made-up organization. A first draft reads:

```
Riverbend has served over 500 students annually since 2019, with strong
outcomes in reading advancement.
```

The real count is 380, and "strong outcomes" has no source. The file regards this as legal exposure rather than a matter of style: the certification page on a federal application states that the submission is true and complete, and false statements carry consequences under the False Claims Act.

Instead of inventing a figure, the skill's good example has Claude leave a placeholder for the organization's director:

```
[NEEDS DIRECTOR] Section 2 — need the exact annual served count and the
reading advancement figure with its source. The 2024 proposal said "over
400" with no citation; this solicitation asks for documented outcomes.
```

After the director answers, the claim is written with exact numbers and a citation:

```
Since 2019 Riverbend has served 380 students annually across four school
districts. 71% advanced two grade levels in reading within twelve months
(internal pre/post assessment, 2024 program year).
```

The placeholder also declines to carry over the "over 400" from the earlier proposal. Text copied from a previous proposal fails in three reliable ways, according to the file: an outdated number survives, the wrong agency name survives, or the text answers last time's requirement rather than the current one. Any of them reads as carelessness to an evaluator. The skill still advises reusing aggressively, provided every reused paragraph is read against the current requirement and the current recipient before it stays.